The chief financial officer of a medical equipment distributor doubts the sales team's projection for the quarter. Some opportunities in HubSpot seem to have sat in the same step for months, and several deal values look like rough guesses.

The skill named hubspot-deals-and-forecast addresses those doubts. It belongs to HubSpot Skills - Automations.app, a plugin of Agent Skills listed in the Claude marketplace, and it analyzes HubSpot deal pipelines, stage aging, win rates, forecast categories, and amount quality. Stage aging refers to how long deals remain in a pipeline stage, which speaks to the stalled opportunities. Amount quality concerns how sound the recorded deal values are, which is her second worry. Win rates and forecast categories bear on the projection itself.

Selecting "Add to Claude" on the plugin's listing gives her the plugin with this skill included.